A protein purification scientist will inherit a batch of newly designed helical proteins and wants to know which sequence problems to spot early, and what ordinary values for small-protein drugs look like.

Binder Gauntlet, the miniprotein binder design skill in Anthropic's anthropics/life-sciences repository, covers this in §2 of its `backtests.md` file. According to the skill's guide, §2 gives a public reference panel of small-protein drugs with computed descriptor ranges. It also names three things to catch in round one for helical de novo designs:

- no tryptophan or tyrosine, which rules out an A280 measurement
- deamidation-prone Asn and Asp motifs in the interface
- alanine-rich stretches that read as hydrophobic on sequence scales

The scientist can read the per-design developability part of the run's validation dossier, `dossier.md`, against that panel and those three items.